An attestation, in App Attest authentication for Claude, is proof that one installation is a genuine, unmodified build of the app you registered. It says nothing about the person holding the device. The token that Anthropic issues in return is scoped to your workspace, expires after 1 hour, and permits only sending messages and counting tokens. Because the token has no end-user identity, a Swift app that uses `.appAttest` in the beta Claude for Foundation Models package must handle any per-user logic itself.